SEP-3398, the Model Context Protocol (MCP) release cycle proposal accepted 2026-10-14, calls for a retrospective once the first release under its process is out. The release managers publish it, and it covers five topics: queue wait times, readiness at soft freeze, SDK beta availability, emergency changes, and manager workload during the overlap between cycles. Soft freeze is the point 2.5 months before release when review closes. Any substantive change to the release process goes through the SEP workflow that MCP proposals follow.